A monitoring script at a robotics manufacturer reports a puzzle: a control's current value matches the recommendation, no sign-off is attached, and the result is still a failure. The developer suspects a bug.

A hidden sign-off can explain it. In security posture results from the Claude Compliance API (`GET /v1/compliance/organizations/{organization_id}/security_posture`), a person can attest a control as Failed (`control_failed`). The response never shows that attestation, so `attestation` is `null`, yet it affects the result while in effect. A manual control gets `status` `failed` and `rating` `failed`. An automatic control whose check passes gets the same pair. On an automatic control whose check already fails, `status` remains what the check gives, and the rating is `failed`.

The script should accept this combination as valid. The Activity Feed records attestations of the kinds that the response leaves out, so the developer can look for the Failed attestation there.